# How to serve `tasks/get` polling from Claude Code

Once your MCP server has answered a Claude Code `tools/call` with a task (a handle for long-running work under the MCP tasks extension), all progress and results travel through `tasks/get`.

**1. Be ready immediately.** Claude Code sends `tasks/get` with `{ "taskId": ... }` right after the task answer, then once per poll interval.

**2. Include the required fields.** Each response carries `"resultType": "complete"`, `taskId`, `status`, `createdAt`, `lastUpdatedAt` and `ttlMs`, which may be `null`. You may add `statusMessage` and `pollIntervalMs`.

**3. Set the pace.** `pollIntervalMs` is the gap in milliseconds between checks, and Claude Code rereads it from every `tasks/get` response, so you can change it during the job. Outside the cloud, values are clamped to the range 250 to 30000, and an absent or `null` value means 2000.

**4. Repeat your progress text.** The `/tasks` view displays `statusMessage` from the newest `tasks/get` response, never from the initial task answer. Omitting the field clears the text, and one of Claude Code's own status messages can replace it.

**5. Deliver the result.** Set `status` to `completed` and place the ordinary `tools/call` result in a top-level `result`:

```json
{
  "resultType": "complete",
  "taskId": "build-7f3a9c2e",
  "status": "completed",
  "createdAt": "2026-10-22T14:03:07Z",
  "lastUpdatedAt": "2026-10-22T14:09:41Z",
  "ttlMs": null,
  "result": {
    "content": [{ "type": "text", "text": "Build succeeded: 212 files, 0 warnings" }]
  }
}
```

A `result` containing `isError: true` is reported as a failure.

**6. Don't deliver outcomes elsewhere.** Claude Code makes no use of `tasks/result`, `tasks/list` or `notifications/tasks`.